One of the two data handling restrictions on Claude's memory-curation jobs has a carve-out. Zero data retention (ZDR) eligibility is missing unless the deployment is self-hosted Managed Agents under Legacy ZDR. HIPAA eligibility is missing as well, and that status extends to every sub-feature of Managed Agents. Both statuses apply to dreams, the research preview feature of Claude Managed Agents that rebuilds an agent's memory store from earlier sessions.